Dmitri joined a web agency this morning. His onboarding checklist says to get his coding assistant talking to the client's analytics account before lunch, but it gives no steps. The assistant is Claude Code and the account is on PostHog.

What he needs is the PostHog plugin for Claude Code, and its marketplace listing gives a setup with two steps. First he installs the plugin:

```
claude plugin install posthog
```

Next he authenticates via OAuth, a standard for authorizing access to an account, by using this command:

```
/mcp
```

The order matters as listed: installation comes first and authentication follows. Once both are done, Dmitri can confirm the connection by trying one of the prompts that the listing suggests, such as "Show me my feature flags" or "What errors happened in the last 24 hours?"